**Q: AI agents already handle code well, so why would a spreadsheet be hard for one?**

Anthropic's case study of Shortcut, the AI spreadsheet tool from Fundamental Research Labs, calls spreadsheet tasks deceptively complex for AI agents and gives two reasons. A single financial model can contain hundreds of thousands of related cells across multiple sheets, and it lacks the scaffolding that coding agents are typically afforded to do their job. The work itself is varied: extracting data from documents, creating formulas across interconnected cells, detecting errors, and auditing models. Finishing or auditing a financial model requires two things at once, accuracy and an understanding of how the sheets relate to each other.